**No picture of the repository at the start**

Helena runs a documentation agency and moved her Claude Agent SDK agent from the `claude_code` preset, the system prompt that the Claude Code CLI uses, to a prompt that she wrote herself. Comparing logged requests, she saw that the new sessions began with no summary of the repository's state, and she suspected a broken setting.

Nothing is broken. The missing item is the git status snapshot, and an Agent SDK session starts without it in three cases:

- It uses the minimal default prompt, which applies when `systemPrompt` (TypeScript) or `system_prompt` (Python) is not set.
- It uses a custom `systemPrompt`.
- It uses a custom main-thread agent that has its own prompt.

Helena's agent is the second case. Claude Code's built-in commit and pull request instructions differ: they still reach Claude with her custom prompt, because they sit in the Bash tool's description.